**Q: When a cited theorem sounds right but the fit feels off, my guess is that a close comparison doesn't always sink the proof. Do the math-olympiad verifier patterns agree?**

They do. Pattern 10, "Same keywords, different theorem", in the math-olympiad plugin's verifier_patterns.md (Anthropic's claude-plugins-official repository) covers citations with the right words and a doubtful fit. The verifier states precisely what the proof needs and what the theorem gives, checking pointwise vs averaged, uniform vs a.e., and finite vs asymptotic.

Sometimes the weaker version is enough, and the comparison closes a gap. Sometimes the gap is real. The pattern's example invokes "Fourier decay ⇒ bound" for a pointwise estimate when the decay theorem needs curvature and you only have it on average.